Citation display for the Claude API's web search tool follows two rules, depending on how the output reaches end users. If an application presents the API outputs directly, citations to the original source must be included. If it modifies the outputs before display, it should show citations as appropriate based on consultation with its legal team. Modification includes reprocessing the outputs and combining them with the application's own material. The citation data, including each source's `url` and `title`, comes back in Messages API responses, where citations are always enabled for web search.